Dev sells replacement parts for home appliances. Some of his listings are named with warehouse codes and others with long strings of search terms, and he asks what a good enough listing looks like.

The catalog refresh in Anthropic's `seo-ai-visibility` skill (Small Business plugin) sets pass conditions for both title and description. A title passes when it says what the product is in plain terms, is not a bare SKU (a stock code), is not a keyword pile, and runs under about 70 characters. The skill's own examples include these two failures:

```
Bad:   HVAC-FLT-2025-B
Bad:   Best Premium High Quality Air Filter Furnace AC HVAC MERV 13 Cheap
```

A description passes when it has at least a few real sentences that answer four questions: what the product is, what it fits, what is included, and what makes it different.